A single retired model, a mandatory beta header and access only through the SDK's beta namespace make a poor foundation for a project begun today. Those are the terms of the older Claude API bash tool, the client tool through which Claude requests shell commands that an application executes. The model in question is the October 2024 Claude Sonnet 3.5, and the header is `anthropic-beta: computer-use-2024-10-22`. That older version is `bash_20241022`. For a fresh integration, the type to declare is `bash_20250124`.